**Operations log: the second half of a Claude Enterprise MCP tunnel removal on Argo CD**

*The install is named `mcp-tunnel`. Connector removal and the stack shutdown finished this morning. Archiving and credential deletion remain, in that order.*

**13:05** The Primary Owner opened the tunnel's page from **Organization settings > Tunnels** (claude.ai/admin-settings/tunnels). She selected **Revoke** in the three-dot menu of each token under **Connect tokens**, then did the same under **Setup tokens**. This comes first and is a separate action, since archiving revokes no tokens.

**13:12** Reminded the team that archiving cannot be reversed and disconnects the tunnel's clusters and hosts. She selected **Archive** from the three-dot menu at the top of the page.

**13:20** Argo CD follows the Helm instructions for credentials. Ran `kubectl -n mcp-tunnel get secrets` and matched the results: `mcp-tunnel` holds the certificate authority (CA) and server certificate stored by setup, `tunnel-connect` the connect token, `tunnel-ca` our own CA, and `tunnel-tls` our own server certificate. There was no `tunnel-setup`, the Secret for a setup token. Our names were unchanged, though replacing a connect token or your own CA would have altered them. Named all four in the command:

```bash
kubectl -n mcp-tunnel delete secret mcp-tunnel tunnel-connect tunnel-ca tunnel-tls
kubectl -n mcp-tunnel get pods,secrets
```

**13:26** The list showed renewal pods, which are allowed to stay on Argo CD, and pods of a failed setup Job, which need removing:

```bash
kubectl delete job,sa,role,rolebinding,netpol -n mcp-tunnel \
  --field-selector metadata.name=mcp-tunnel-setup
```

**13:31** One object stayed. Opened it with `kubectl edit` and removed its `argocd.argoproj.io/hook-finalizer` finalizer, the fix for an object that stays under Argo CD.